**Troubleshooting guide: calls with the wrong arguments or the wrong tool**

In Anthropic's small-business plugin, `shared/connector-call-shapes.md` lists connector calls whose obvious parameter shape fails. It treats these as requirements that the tool descriptions leave unclear, not as bugs, and asks Claude to read the relevant row before first calling a connector.

**A bare Square call fails.** `get_service_info` and `get_type_info` need a `service` string, such as `payments`, `refunds`, `inventory` or `customers`. After that, `make_api_request` runs against that service.

**Mailchimp's `get_capabilities` is incomplete.** It needs two inputs: `user_request`, which states in words what the owner is trying to do, and a `category` from its enum. The connector's own instruction is to present the reply verbatim.

**Shopify stock is wanted for many products.** `get-inventory-levels` accepts one `productId` per call and has no bulk read. Loop over the products that the run needs, and say how many were read if the catalog is large.

**A QuickBooks customer search uses `query`.** The parameter of `qbo_contact_search_customer` is `customer_name`.

**QuickBooks overdue payables are negative.** `qbo_accounting_get_ap_aging_summary` nets vendor credits into buckets. Read `qbo_accounting_get_ap_aging_detail`, leave `transaction_type` unset, and bucket the rows.

**HubSpot returns "Missing required field".** The error from `query_crm_data` does not say which field, but it is `sql`. The query is in HubSpot's dialect, with one object type, no JOINs and `hs_object_id` as the id. Call `tool_guidance` first and check property names with `search_properties`.

**HubSpot is asked for "open deals".** `get_crm_objects` takes explicit object IDs only, so start with `search_crm_objects` and filters.